The Claude's connectors tab in Claude Tag gives broad reach to the first credential you add for a service such as Sentry: it is on in every workspace and every channel as soon as you save it. If the Sentry connector should apply more narrowly, look into where a new connector applies before clicking Connect, since that click is what saves it.